**Can I get the commercial-legal nda-review skill to push back on the other side's terms, or just write me a fresh NDA?**

Neither is within its job. The skill, which belongs to the commercial-legal plugin in Anthropic's claude-for-legal repository, describes its own limit this way: "It does not negotiate. It sorts." Its purpose is to triage inbound NDAs into GREEN, YELLOW or RED so that lawyers spend time only on the ones that need it. Drafting an NDA is also excluded. If the answer is "use our paper," meaning the company's own form, the user pulls that form from the company's CLM (contract lifecycle management system) or document system.